**Glossary: terms in the settings errors of a self-hosted Managed Agents server**

Risk detection reviews agent sessions on a self-hosted Claude Managed Agents server and can email you about high-risk ones. The terms below appear when its settings are wrong.

**Settings error.** This is a message in the server log that points to a bad setting. You identify it by searching the log for the known error text, which the logged message contains. Correcting the setting isn't the last step, because the server needs a restart after each fix.

**`check-mail`.** This command also shows the mail-related settings errors, so mail problems can be read in two places. For errors that aren't about mail, use the server log.

**The upgrade.** The message `the server does not offer the upgrade` refers to STARTTLS, which switches an open mail connection to TLS. Move to a mail server, or a port, that offers STARTTLS.

**Authority.** A certificate authority signs the mail server's certificate. `the certificate is signed by an authority this host does not trust` means that your server doesn't trust the signer. You can get a certificate from an authority that the server already trusts, or set the server up to trust your own authority.

**Display name.** In `Risk Alerts <alerts@example.com>`, the words `Risk Alerts` are the display name. Settings don't accept one. When `must be one plain email address` appears, reduce the value to the `local@domain` form, here `alerts@example.com`.

**Section.** This is a named group of keys in the settings file, such as the `mail` settings. Two sections with the same name produce `a key is written twice`, and merging them into one clears it.